For her design portfolio site, Amara wants Claude to write a poem for each landscape photo. She has already turned a JPEG into base64 text in Python and is stuck on the final step of actually sending it off.

The Anthropic Python SDK does this through `client.messages.create`. As the Claude Cookbook image tutorial of March 3, 2024 does, she imports `Anthropic`, creates a client, and passes three arguments: the model `claude-opus-5-5`, `max_tokens=2048`, and the list of messages containing the image.

```python
from anthropic import Anthropic

client = Anthropic()
message_list = [
    {
        "role": "user",
        "content": [
            {
                "type": "image",
                "source": {"type": "base64", "media_type": "image/jpeg", "data": base64_string},
            },
            {"type": "text", "text": "Write a sonnet based on this image."},
        ],
    }
]
response = client.messages.create(model="claude-opus-5-5", max_tokens=2048, messages=message_list)
```

`base64_string` is her encoded photo. The same call works whether the picture was read from disk or downloaded from a URL and then encoded.